**There are two ways to get Claude on Google Cloud, one managed by Anthropic and one by Google. Does my choice change which models can decline a request with `stop_reason` set to `refusal`?**

No. That stop reason marks a classifier refusal, in which a safety check declines the request. Claude Models on Google Cloud (Anthropic managed) and Claude Models on Google Cloud (Google managed) both offer classifier refusals through the Messages API, status Available, on one shared set of 12 models:

- Claude Fable 5.2, Claude Fable 5.1, Claude Fable 5
- Claude Mythos 5.2, Claude Mythos 5.1, Claude Mythos 5
- Claude Opus 5.6, Claude Opus 5.5, Claude Opus 5
- Claude Sonnet 5.6, Claude Sonnet 5.5
- Claude Haiku 5.5

Whichever of the two you choose, plan to detect refusals for these models.